# Pairing session: a finance analyst tries the Anthropic Terraform provider

Tomás has the billing role and wants to run his team's Claude Managed Agents configuration from his laptop against the Claude API. Ines, who maintains it, sits in.

**Tomás:** I'm signed in. Does Terraform now have the rights of the team's pipeline?

**Ines:** It has yours. A login acts with the role of the person behind it. As billing, you can read agents, deployments, vaults, vault credentials and environments, but the API refuses to let you create, change or destroy them. The user role has the same limit.

**Tomás:** So reading always works?

**Ines:** Not for skills. An `anthropic_skill` takes a developer role or higher just to read. Memory is the opposite case: memory stores and memories ask for no developer role at all.

**Tomás:** I saw a `--scope org:admin` option. Would signing in with it give me more?

**Ines:** It would give you a different set. Managed Agents resources need a login's default scopes, and that flag replaces them. Our pipeline has a similar constraint: its federation rule carries `workspace:developer`, the only scope that works for these resources.

**Tomás:** What about a personal key scoped to the workspace?

**Ines:** Your role limits that too, and the limit includes skills and reading environments.

**Tomás:** Then I need to be a developer across the organization?

**Ines:** That's one way. The developer role counts if you hold it in the organization or in the workspace that your login acts in. At the workspace level, Workspace Limited Developer qualifies as well. We'll request that role in the agents workspace and keep your default-scope login.